**Troubleshooting: every Compliance API endpoint returns 400**

*Symptom.* All calls to the Claude Compliance API fail with status 400, type `invalid_request_error`, and this message:

```text
Compliance API is not enabled for this organization
```

*What it rules out.* The key itself is valid. A key that is unrecognized, deactivated or expired produces a 401 Unauthorized, which is fixed by re-enabling or replacing the key. The request syntax is also sound: a 400 from this API means that a well-formed request had a parameter or header rejected, or that the API is not enabled.

*Cause.* The Compliance API is off for the organization or parent organization that the key belongs to. Each endpoint gives this answer until the API is enabled. An integration that worked earlier can begin to see it too, because the response returns if an administrator switches the API off.

*Fix.* Enable the Compliance API and then resend. Automatic retries of the unchanged request accomplish nothing while the API remains off.

*Exception.* A linked Claude Console organization with Enterprise Frontier Safeguards is treated differently. Certain endpoints continue to serve it while the Compliance API of its parent organization is off.

*A related 400.* In that same kind of organization, a response may carry `api_key_not_restricted_to_organization` in `error.details.error_code`. The key predates the moment when the Compliance API turned on for that organization alone, and such a key can cover every organization under the parent. Create a new Console Admin API key in the organization and resend with it. The new key is restricted to that organization.